Léa tests a desktop app on her Mac and has Claude click through it for her. After updating Claude Code, one step of her usual routine was refused, and a heavy design program that opens slowly was abandoned partway through launching.

She is relying on computer use, the feature through which Claude operates apps, and Claude Code 2.1.329 (November 19, 2026) changed it on macOS in two ways. It updated computer use to newer safety rules, so some actions are refused and some apps have less access. It also changed computer use to give up on an app launch that has not finished after 30 seconds.

The refused step fits the first change, and the abandoned launch fits the second. For the slow program, Léa can open it herself before handing over the task, and she can perform any refused step by hand.